A two-person team building a recipe-planning assistant wants customers to pay for their own Claude usage, and is nervous about trying the linking flow on the real registration. They assume that a throwaway copy is mandatory.

It isn't. With Linked billing, a beta feature of the Claude API in which customers pay for a product's Claude usage through their own Claude organization, the product is registered as an OAuth app in the Claude Console. A new app starts in testing, so the team can try linking with the production app and its test users.

Registering a separate app for testing is also allowed. The two stay independent: each app has its own connections, test users, status, and operator service account (the non-human account that bills linked customers). A test app therefore needs a different service account from the production app's operator.